A Cohere API key is required to run the reranking evaluation in the Claude Cookbook's contextual retrieval guide for RAG, published September 13, 2024, because Cohere's `rerank-english-v3.0` model rescores the retrieved chunks. The Python code imports `cohere`, reads the key from the `COHERE_API_KEY` environment variable with `os.getenv`, and passes it to `cohere.Client`. This setup happens inside the function `evaluate_db_rerank`.

```python
original_data = load_jsonl(original_jsonl_path)
co = cohere.Client(os.getenv("COHERE_API_KEY"))
```